A static page, a React component, or a diagram can be put at a public URL by Claude, provided that the artifact is self-contained. The publishing goes through Railway Functions. "In seconds" is the speed claimed for it by the Claude marketplace listing of the Railway connector, which is the integration that gives Claude this ability by connecting it to a user's Railway workspaces.